Having GitHub enforce reviews on an agent's pushes takes more than requiring reviews in branch rules. The agent's app also has to stay off the bypass lists, which means the bypass list of every ruleset and, in a classic branch protection rule, the **Allow specified actors to bypass required pull requests** list. For PR Steward, the pull request agent, running in an Anthropic-hosted environment, the app to leave off is the Claude GitHub App.